**Telling Claude which pull request to review**

So that Claude knows which pull request a review concerns, a Claude Code Action v1.0 workflow has to state the repository and the PR in its `prompt`, and the migration guide says to do this always for PR reviews. The values come from the GitHub expressions `${{ github.repository }}` and `${{ github.event.pull_request.number }}`. They open the prompt, before the task itself, on lines labeled `REPO:` and `PR NUMBER:`.

```yaml
- uses: anthropics/claude-code-action@v1
  with:
    prompt: |
      REPO: ${{ github.repository }}
      PR NUMBER: ${{ github.event.pull_request.number }}

      Review this PR for security issues
    anthropic_api_key: ${{ secrets.ANTHROPIC_API_KEY }}
```